A `deny_reason` in Inference hooks should be written with the end user as its reader. The organization's AI security server returns this text when it denies a request, and the blocked user sees it. Good text says what to change, such as which kind of content to remove. A scanner code that only your team can interpret is the thing to avoid. Inference hooks are available only to Claude Enterprise organizations.